**Q: My recall went up a little after I added a review rule. How do I know that's not luck? Do I need to do the statistics myself?**

Claude makes that call for you in Claude Code. When you rerun the `/eval-builder` eval after adding a rule to `REVIEW.md`, Claude shows whether the scores changed by `more than chance` and recommends whether to keep the rule.

Recall counts the known bugs `/code-review` caught, and noise is the average number of comments per review of a healthy pull request. If noise dropped, ask Claude which comments disappeared, since some may have been real bugs. Keep auto-updates disabled and use the same model and test set so that the runs are comparable. `/eval-builder` is in public beta for Claude subscriptions on v2.1.346 or later.